**Should I sort thinking-break causes by number of failed requests?**

*Our Claude API app loses Claude Fable 5.2 reasoning for several reasons. I planned to list the noisiest failures first.*

Rank by reasoning lost instead. Under preserved thinking, an edit to an earlier turn invalidates every `thinking` block after it, and each stale block fails again whenever it is replayed. Request counts therefore overstate the damage. In a preserved-thinking migration report, the causes go in a table with these columns:

```
Pattern | Site (file:line) | Traffic class | Deliberate? | Conversations affected | First-break turn | Reasoning lost (turns)
```

Caption the table "ranked by reasoning lost". The site column points to the code that makes the edit, and the "Deliberate?" column records whether the edit is intentional.